An ID that starts with `sesrsc_`, for example `sesrsc_01ABC...`, identifies a resource attached to a Managed Agents session. You get one when you attach an uploaded file to an open session: the file ID goes in, and a resource carrying its own ID comes back. In the Anthropic Java SDK, the attaching call is `client.beta().sessions().resources().add(...)`, and the accessor on its result is `resource.id()`.

```java
var resource = client.beta().sessions().resources().add(session.id(), ResourceAddParams.builder()
    .betaManagedAgentsFileResourceParams(BetaManagedAgentsFileResourceParams.builder()
        .fileId(file.id())
        .build())
    .build());
var resourceId = resource.id(); // prefixed sesrsc_
```